**We've sold a trip and half the suppliers haven't replied yet. Am I right that the itinovo CRM plugin has something that chases them and stores their answers?**

Yes. The skill is `confirm-with-suppliers`, part of the itinovo CRM plugin in the Claude marketplace. As its listing describes it, the skill asks suppliers to confirm the services of sold trips in itinovo, the CRM for travel agencies, tour operators and DMCs. It chases the answers that are still missing, and it records what a supplier confirmed. The recorded details that the listing names are the code, the price, the option, the cancellation terms and the payment dates.